**One of my MCP tunnel pods shows `1/2` under READY. That's probably fine, yes?**

No, a healthy Claude Enterprise MCP tunnel deployment on Kubernetes has every gateway pod at `2/2`. List the pods by their label:

```bash
kubectl -n mcp-tunnel get pods -l app.kubernetes.io/component=gateway
```

Check the `READY` column for each row. One pod at `2/2` doesn't make up for another at `1/2`, because the expected output is `2/2` on each pod, and anything else means the connection check hasn't passed. Readiness is also just one part of that check. The tunnel client's log should have `relay authenticated` lines that list your route names and no `at capacity` line. Only a tool call through a connector proves that the domain and certificate are correct.